**We already have a key in Azure Key Vault. Must I generate a fresh one to use it with Claude's customer-managed encryption?**

An existing key works for customer-managed encryption keys (CMEK) under two conditions. First, it must be a supported type: 256-bit AES (`oct-HSM`, Premium vault), hardware-protected RSA (`RSA-HSM`, 3072-bit or larger, Premium vault), or software-protected RSA (`RSA`, 3072-bit or larger, Standard or Premium vault).

Second, it must carry the organization tag:

```text
anthropic-org-<ORGANIZATION_UUID>=true
```

`<ORGANIZATION_UUID>` is your Anthropic organization ID in lowercase, meaning the UUID without the `org_` prefix. Verification in Claude fails when this tag is missing, so add it before you register the key on Claude Platform or Claude Enterprise.